**We want our logo, a banner and a custom name in Claude Desktop. Can all the branding be handled from the Admin Console?**

Most of it, but the logo is an exception. In Claude Desktop on 3P, branding falls under the Appearance category of managed-configuration keys. Seven of them work with the Admin Console:

- `endUserAttribution` (End-user attribution)
- `deploymentDisplayName` (Deployment display name)
- `disableConfigDeprecationWarnings` (Hide configuration deprecation warnings)
- `organizationAnnouncement` (Organization announcement)
- `banner` (Organization banner)
- `sessionStatusLine` (Status line)
- `disableFeatureDiscovery` (Hide feature announcements)

Two carry no Admin Console badge: `deploymentDisplaySubtitle` and `deploymentLogo`. Your banner and display name are covered, while the logo needs another route. Unless labelled otherwise, a key can be set in an MDM profile or the local configuration file, or returned from a bootstrap server.